**Q: How do I give a single Slack channel more network access in Claude Tag? And will the same steps work for our Slack Connect channel?**

Create an organization-shared environment whose network access level is more permissive than the current one. An environment is the sandboxed compute configuration that sessions run in. Next, open the page for the workspace or channel in Claude Tag's admin settings and choose the new environment under **Advanced > Sessions > Environment**. Since each session uses just one environment, bring over anything the work still depends on, like the setup script and environment variables.

For the Slack Connect channel, these steps won't take effect. Claude runs there with channel-only access, and wherever that's the case, the environment assigned to a scope doesn't apply.